**What port does the Claude Code webhook channel example listen on, and how do I keep a quiet event stream from closing under Bun?**

The `webhook.ts` example for Claude Code channels, which are research preview MCP servers that push events into a session, starts its HTTP listener with `Bun.serve` on port 8788, bound to `127.0.0.1`. The setting that protects the stream is `idleTimeout: 0`:

```ts
Bun.serve({
  port: 8788,
  hostname: '127.0.0.1',
  idleTimeout: 0,  // don't close idle SSE streams
  async fetch(req) {
    // route requests here
  },
})
```

The example holds a server-sent events (SSE) stream open at `GET /events` to show Claude's replies and permission prompts, and a zero idle timeout keeps that connection from being closed while nothing is being sent.